In one insurance office, a few analysts have worked out clever ways to use an AI assistant, but each trick stays with the person who found it. The training coordinator wants those methods to reach everyone.

Thomson Reuters CTO Joel Hron named this as the biggest untapped potential for Cowork at his company, in a Q&A with Anthropic. Cowork lets Claude complete tasks autonomously on local files. So far, he said, Thomson Reuters had let individuals and teams build skills organically, prove value and share within their groups. The next step is moving from person-by-person learning to reusable internal capabilities: shared plugins, standard workflows for common tasks and a way to distribute "how we work" patterns across the enterprise. He compared it to engineering norms like code review, with lightweight mechanisms so the best approaches spread quickly and safely.